**Q: Was it Smartsheet's AI lead who said companies are wrong to treat AI adoption as a tools problem?**

Yes, that was Drew Garner, SVP of AI & Data Platform at Smartsheet. He said most companies "think it's a tools problem" and continued: "It's not. It's a knowledge problem." Garner argued that you have to change your culture to be OK with letting the tool write code for you, then go further by teaching it your team's patterns so that it improves at the team and org level, not just individually.

Smartsheet's engineers faced their own version of this before Claude Code. Their existing AI coding tools stopped at line-level code completion, and data sat fragmented across Snowflake, service databases and internal APIs.